Delete a Telemetry Destination (`DELETE /v1/organizations/telemetry_destinations/{destination_id}`), a beta organization endpoint of the Claude API, ends span delivery to the one destination named in the request. Once the destination is deleted, the API sends it no more spans. The workspaces it covered are not necessarily cut off from export: their spans keep going to any other destinations that cover those same workspaces.